**`max_tokens=200` and the rest of the `moderate_message_with_definitions` request**

`max_tokens=200` is the token limit in the request made by `moderate_message_with_definitions`, Anthropic's Python moderation example. The call uses `claude-haiku-4-5-20251001`, picked for lower costs, and sends the prompt string `assessment_prompt` as a single user message through `client`, a Claude Python SDK client.

```python
response = client.messages.create(
    model="claude-haiku-4-5-20251001",
    max_tokens=200,
    messages=[{"role": "user", "content": assessment_prompt}],
)
```

After parsing the reply, the function returns `contains_violation, violated_categories, explanation`. For a message with no violation, the second value is `[]` and the third is `None`.